**Q: I figured an exported shell variable always beats a config file. But Claude Code seems to be using the value from my settings.json. Bug?**

That is the expected behavior. When the same variable appears in your shell and in the `env` block of a Claude Code settings file, the settings file value applies in most sessions. Claude Code writes each `env` entry into its process environment, which replaces whatever was inherited from the shell.

For example, if your settings file contains `"API_TIMEOUT_MS": "1200000"` under `env` and your shell exports a different number, most sessions use `1200000`. The word "most" matters: some sessions keep the inherited shell value instead, and a few variables are special-cased.